Which install answers a request while an MCP tunnel in Claude Enterprise is moving to a new certificate option? Either one can. The old install and its replacement may each receive any request during the period when both are connected. That overlap also uses up capacity, because the old install and the new one are both counted toward the tunnel limits.